**If we self-host Claude Code cloud sessions, what stays on our machines and what does Anthropic see?**

Repository checkouts, build artifacts, secrets and any files a session creates or modifies stay on the machines you provision. The conversation leaves your network: prompts, responses and tool results go to `api.anthropic.com`. Anthropic stores the session transcript so that you can resume the session from another supported surface.

One exception concerns secrets. When sessions go through a self-hosted Agent Proxy, the proxy in your network that adds saved credentials to sessions' requests, what Anthropic receives can also include secrets that the sessions send. These boundaries apply to Claude Code self-hosted environments, in public beta on Team and Enterprise plans. The Agent Proxy is in public beta as well and needs Claude Tag.